The iOS Simulator pane in Claude Code Desktop streams an app running in Apple's iOS Simulator next to the conversation, and it supports the iPhone Duo simulator. In the pane, the simulated iPhone Duo can be folded into each of its three poses: closed, half open, and open. The pane is in public beta on macOS for Pro, Max, Ultra, Team, and Enterprise plans. It isn't available to Enterprise organizations with a HIPAA configuration enabled or with a third-party provider. iPhone Duo testing also needs Claude Desktop v4.29.0 or later and Xcode 27.1 or later.